**Why do my files in `./sutro_memories/` vanish each time I run `06_memory.py`? Bug?**

It's intentional. `06_memory.py`, step 6 of the building-blocks code-along in Anthropic's cwc-workshops repository, wipes and recreates `./sutro_memories/` on every run, and the README says of this, "That's on purpose."

The script demonstrates the memory tool and context editing. The memory tool is client-side: Claude asks to `view` and `create` files under `/memories`, and your code decides where they land, here `./sutro_memories/`. A run covers two sessions: session 1 is the Saturday debrief, and session 2, a brand-new conversation set a week later, reads what session 1 wrote. Look in the directory after a run, because the next run clears it. Context editing drops old tool results server-side once a conversation gets long.